A language-practice app saves each Claude reply to its database and replays the conversation on the next turn. The developer wrote a filter for the marker blocks that appear after a model switch, and a second worker service reads the same stored history.

Those markers are `fallback` blocks, which the Claude SDKs' client-side refusal fallback middleware (beta; Python, TypeScript, C#, Go, Java, PHP, Ruby) adds when it hands a refused request to another model. The middleware strips `fallback` blocks from the history before sending, so responses can be saved unchanged and clients with the middleware need no filter for those blocks.

The worker is different if its client has no middleware. It transmits the `fallback` blocks exactly as stored, and the Claude API then requires a `server-side-fallback` beta. Registering the middleware on the worker's client, or sending that beta, covers it.